**We swept a pile of model, effort and thinking settings for a Claude API workload. I'd like to show only the winners in the write-up, to keep it short. Any objection?**

Yes, the report shows all of them. After a measured latency search, in which many changes are weighed on an eval, the results part of the report includes a plot or a table of every configuration. A configuration is one combination of model, effort and thinking. Either format works, as long as the losing configurations appear too.

The rest follows the standard latency report's skeleton, with the options table serving as the record of what was tried. That table has one row per lever looked at, each marked kept, dropped, can't tell or not tried.